A user's question and an agent's answer in a Managed Agents thread can be told apart by the event's `type`: `user.message` for the first and `agent.message` for the second. In Anthropic's sample output, each one also has an `id` such as `sevt_011CZkZGPp1iBcp4kaQSihUm`, a `processed_at` timestamp such as `2026-03-15T10:00:00Z`, and a `content` array of blocks like `{"text": "Let me look up order #1234 for you.", "type": "text"}`. That sample is the response of List Session Thread Events, a beta Claude API endpoint.